# Kickoff checklist for an Enterprise Frontier Safeguards rollout

Use this list at the planning meeting for Enterprise Frontier Safeguards (EFS), in beta on Claude Platform. The work in the Claude Console proceeds from getting access, to adding cloud resources (buckets and encryption keys), to turning on EFS for a workspace, to an optional policy for new workspaces, and ends with a check of the setup. Some decisions in that sequence are irreversible, so settle the items below beforehand.

- [ ] **The storage provider is chosen.** The bucket can live on Google Cloud Storage or Amazon S3.
- [ ] **The account and region are fixed.** The region must be a supported one, and Anthropic's recommendation for S3 is `us-east-1`.
- [ ] **AWS policies have been inspected.** Where resource control policies (RCPs) shut out accounts from outside the AWS organization, ask early for an exception covering Anthropic's AWS account.
- [ ] **Reviewers are named.** Anthropic Human Review must be off when the customer owns the storage. Safety Cases then fall to people at the customer's organization to review.
- [ ] **The key decision is final.** Among getting access, using customer-owned storage and attaching a customer-managed key, the key alone is optional. Its attachment is permanent.
- [ ] **The side effects of a key are accepted, if one will be attached.** Some features turn off. Access Transparency, which keeps a record of Anthropic personnel access to the data it covers, can turn on permanently.
- [ ] **The team has decided on a policy for new workspaces.** Setting one is optional, so leaving it out is a valid outcome.